# Annotated Request: Removing a Group's Installation Setting

In the Plugins API, an installation setting determines who can use an organization-owned plugin. It applies either to the whole organization or to one group. This raw HTTP request removes one such setting:

```http
DELETE /v1/organizations/plugins/{plugin_id}/installation_settings/{target}
x-api-key: <Enterprise Admin API key>
anthropic-version: 2026-10-21
```

**The request line.** `DELETE` removes the setting, and `POST` on the identical path sets it. A default for all the plugins in a marketplace is a separate matter, handled by `POST /v1/organizations/plugin_marketplaces/{marketplace_id}`.

**`x-api-key`.** The value is an Enterprise Admin API key. The organization's primary owner creates it in claude.ai, on the **API** page under **Organization settings**. Because the organization owns the key, it keeps working after its creator has left. Do not share it, and keep it out of source control.

**`anthropic-version`.** A request built by hand carries `2026-10-21` here. The SDK and the `ant` CLI add this header themselves, so code that uses them leaves it out.

**The absent header.** `content-type: application/json` is required whenever a request has a JSON body. The request above has no body, so two headers are enough.

**Who can send it.** The Plugins API serves Claude Enterprise organizations only. It is unavailable to Claude Platform (Claude Console) organizations and to organizations with HIPAA readiness enabled. For eligible organizations, access control is one of six jobs. The others are taking inventory, publishing plugins and versions from in-house pipelines, choosing the version members are served, downloading plugin files for review, and checking a Git marketplace before connecting it.